**Helm charts for self-hosted Claude Managed Agents**

The two Helm charts in the self-hosted Claude Managed Agents release are Anthropic's recommended way to deploy it in production, on Kubernetes. They take the place of the Docker Compose stack once you leave development. The Compose stack, which runs the server, its PostgreSQL database and the workers on one machine over plain HTTP, is not intended for production.